Minor versions of the Anthropic Python SDK carry no guarantee of full backward compatibility. The `anthropic` package generally follows SemVer (Semantic Versioning) conventions, but three categories of backward-incompatible change may appear in a minor release. They are changes that only affect static types without breaking runtime behavior, changes to technically public internals not intended or documented for external use, and changes not expected to impact the vast majority of users in practice.